**Q: I'm on Ubuntu 22 and my app has no plans to draw anything fancy. I assume the X11 packages are optional for the Zoom Meeting SDK?**

They aren't. The Meeting SDK Linux reference in the partner-built Zoom plugin for Claude (anthropics/knowledge-work-plugins) labels the X11/XCB libraries "required by SDK" on Ubuntu 22/23. There are eight of them, installed with apt-get after the build essentials, build-essential and cmake:

```bash
apt-get update
apt-get install -y build-essential cmake

apt-get install -y --no-install-recommends --no-install-suggests \
    libx11-xcb1 \
    libxcb-xfixes0 \
    libxcb-shape0 \
    libxcb-shm0 \
    libxcb-randr0 \
    libxcb-image0 \
    libxcb-keysyms1 \
    libxcb-xtest0
```

A separate group of Ubuntu packages in the same reference, including libdbus-1-3 and libgl1, is the one marked optional but recommended.